Mei writes the mobile app for a food delivery startup. Every backend route fails differently, and she can't tell users which box on a form they filled in wrong. She wants the next service specified so that failures look alike everywhere.

For error handling, the sample REST API prompt for Claude Code in Anthropic's guide "Scaling agentic coding across your organization" makes four requests. It wants a consistent error response format across all endpoints. It lists the appropriate HTTP status codes: 200, 201, 400, 401, 403, 404, 409 and 500. Error messages are to be detailed in development and generic in production. Finally, request validation errors carry field-specific messages.

The first request would let Mei handle failures from every route in one way, and the last would tell her app which input was rejected. She can ask her backend colleague to put all four into the prompt.